**Which fields come back for project attachments?**

*I'm modeling the Compliance API's List project attachments response for our Claude Enterprise org. Do all entries look alike?*

The top level has `data`, `has_more`, and `next_page`. Entries in `data` vary by type, as this sample response shows:

```json
{
  "data": [
    {
      "id": "claude_file_01UaT9wBcDfGhJkLmNpQrSv7",
      "created_at": "2026-04-10T08:09:10Z",
      "filename": "dashboard_mockup_v1.pdf",
      "mime_type": "application/pdf",
      "size_bytes": 482133,
      "md5": "56367e4d2705cc9c025ad07424e944f0",
      "type": "project_file"
    },
    {
      "id": "claude_proj_doc_01YnT8sBcWvUtXzQpMkRfDgH",
      "created_at": "2026-04-10T08:09:11Z",
      "filename": "requirements.md",
      "mime_type": "text/plain",
      "type": "project_doc"
    }
  ],
  "has_more": false,
  "next_page": null
}
```

Here the file upload (`project_file`) and the plain-text document (`project_doc`) share `id`, `created_at`, `filename`, `mime_type`, and `type`. Only the file upload shows `size_bytes` and `md5`, so your model should not require those two on every entry.